**The role of examples in classifying support tickets with Claude**

In ticket routing on the Claude API, a model such as `claude-haiku-5-5` reads a customer's message and assigns an intent, meaning the category of request. An example is a sample ticket placed in the prompt together with its correct intent. Of all the ways to raise a classifier's performance, supplying examples is the most effective.

One place to apply them is where customers speak indirectly. The message "I've been waiting for my package for over two weeks now" reads as a statement, but it might be asking for order status, and Claude might misclassify it. Real customer messages of this kind, each labeled with the underlying intent, give Claude guidance on such requests.

For particularly nuanced intents, examples should come with an explanation. Suppose a team finds Invoice Clarification hard to separate from Payment Processing. Besides sample tickets for both, the prompt should say what sets each intent apart. With the distinction written down, Claude can carry it over to other tickets.

A single prompt has practical limits, and two situations expose them. First, every added class calls for more examples, so a long list of classes can make the prompt unwieldy. Second, when requests vary widely, it can be hard to fit enough examples into one prompt.

Retrieval addresses the second limit. The examples are kept as a dataset in a vector database, a similarity search runs for each incoming query, and the most relevant examples are pulled out for that ticket. This design has been shown to improve accuracy from 71 percent to 93 percent. A detailed treatment appears in the classification recipe, found at https://platform.claude.com/cookbook/capabilities-classification-guide.